Only internal use gets Enterprise Frontier Safeguards (EFS) when a platform's end customer on Amazon Bedrock also serves Claude to customers of its own, and for that reason the platform uses two user profiles for such a company. A customer arriving with a profile it intends to keep is handled by marking the existing one eligible instead of creating another. If the customer is purchasing API access from the platform, the change is to the profile's access type, which becomes `passthrough`.